Reporting how Claude is configured across an organization's Slack takes more than API calls. Certain channels, Enterprise Grid workspaces, Bundles (named sets of access such as connectors and repositories) and Bundle attachments never appear in the returned lists, and a channel shared across Grid workspaces may behave differently from its returned settings. These are the known gaps of auditing with the Claude Tag API, which is in beta for Claude Enterprise organizations only. The auditor turns to claude.ai to find Grid workspaces that haven't been set up and attachments that point at neither a channel nor a workspace.